**Why would it matter who wrote the expected answers, as long as they look correct?**

It matters because of how reference-match scoring works: an output earns credit for matching the stored expected answer, often called the gold. If that gold was derived from one of the models being compared, the score rewards imitating that model.

For any Claude app eval, find out whether the expected outputs were human-written, human-verified or generated by a model, and in the last case, which model. Ask the app's owner directly instead of guessing. The risk applies especially in a model migration where the gold came from the incumbent, the model currently in use.